A colleague edits a storage destination on the Claude Console's Data retention page, and later you want a log entry for it. On Claude Models on Google Cloud (Anthropic managed), where that page is used to configure the beta Enterprise Frontier Safeguards, the edit belongs to a group of unrecorded changes. The group also covers the policy for new workspaces and a workspace's storage, key, or Anthropic Human Review. None of them appears in Cloud Audit Logs.